A tutoring marketplace reuses last year's settings to reconnect its session calendar to Claude, and setup of the MCP tunnel in Claude Enterprise returns a 400. The status alone says little, so the developer reads the rest of the message. Three causes have direct fixes:

- **`maximum of 2 non-archived certificates`:** Make room for the new certificate authority (CA) by revoking an unused certificate with an Owner. Requests fail immediately on any install that still uses a revoked CA.
- **An archived tunnel:** Set up a new tunnel, because archiving is permanent.
- **A disabled or revoked customer-managed encryption key:** Have the key turned on again.

Here the old tunnel was archived, so a new one is needed. A 400 for the organization's configuration is different and goes to the Anthropic account team.